**A while back we switched something off because our gateway didn't get along with auto mode. Now the self-hosted runner log shows `off reason=variable_off`. How do we undo it?**

The setting to look for is `CLAUDE_CODE_AUTO_MODE_SERVER`. With `variable_off` on the `auto mode server check` line, the fix is to remove that variable wherever it's set, for example in your wrapper script, the runner's environment variables, or the `env` setting.

Order matters in your case. Because a gateway was the reason you turned it off, first have the gateway (or proxy) pass auto mode's server-side classifier review through, and only then delete the variable. Do the removal on your test runner, restart it, and test in a new session. This applies to Claude Code self-hosted environments, in public beta on Team and Enterprise plans, with v2.1.341 or later on runner and session.